**Tired of maintaining our homegrown agent loop, but we want to keep running the process. Options?**

*We built on the Messages API, and the loop and tool plumbing have become a chore. Operating the process ourselves is fine; we like that part.*

The Claude Agent SDK matches that split. It provides the agent loop and tool execution, and it does so in a process that you operate. You stop writing the loop but remain the one running it.

Among the three Claude build paths, the Agent SDK sits in between on control versus offloading. The Messages API, where you are now, gives the most control and leaves the loop, tools, and infrastructure to you. Claude Managed Agents offloads the most, because Anthropic hosts the loop, tool execution, and runtime.